`CreateZoomVideoSDKObj()` is the global factory function of the Zoom Video SDK for Windows. It returns an `IZoomVideoSDK*`, the root object from which the SDK's helpers and session object are reached. In the singleton-hierarchy guide of the partner-built Zoom plugin (anthropics/knowledge-work-plugins), this function occupies Level 0, the top of an object hierarchy that the guide describes as 5 levels deep.

```
CreateZoomVideoSDKObj() → IZoomVideoSDK*
```